**Finding which Claude organization setting changed**

To learn which organization setting was changed and what it held before and after, read Anthropic's Compliance API activity feed at `GET /v1/compliance/activities`. Each changed setting is reported as its own entry: `type` identifies the setting, `previous_value` gives the earlier state, and `current_value` gives the new one. Code that parses an entry should allow either value to be absent or null. These entries are collected in the `updates` array of a `ClaudeOrganizationSettingsUpdated` activity.